# Worked example: one end customer through list changes and the end of ZDR

A software company builds on Claude Platform and offers zero data retention (ZDR) to its eligible customers, called end customers. It matched Northwind against a version of Anthropic's eligibility list, marked Northwind's user profile with that version's ID, and began serving Northwind with ZDR.

**Anthropic publishes a new version and retires the old one.** The company doesn't resend anything for Northwind. Existing marks are unaffected by new or retired versions.

**Northwind isn't in the new version.** Because Northwind was eligible when the company first served it with ZDR, it keeps its eligibility even though it has left the list. Only word from Anthropic to the contrary would change this. Claude Opus 5.6 has its own date, since for that model eligibility is required at the first ZDR service on or after February 1, 2027.

**The company ends ZDR for Northwind.** It starts by no longer sending Northwind's requests with ZDR. Next it checks whether Northwind also has Enterprise Frontier Safeguards through the company, because in that case the mark must stay. Northwind doesn't, so the company removes the mark with the Python SDK:

```python
client = anthropic.Anthropic()

profile = client.beta.user_profiles.update(
    "uprof_011CZkZCu8hGbp5mYRQgUmz9",
    policy_attestations={"efs_edc_20261119": None},
    betas=["platform-efs-attestation-2026-11-05"],
)

print(profile.policy_attestations)
```

Removal goes through the beta that marking uses, `platform-efs-attestation-2026-11-05`, and it works by setting `efs_edc_20261119` to `null`, written `None` in Python. The company confirms the result from the response, where `efs_edc_20261119` is now absent from `policy_attestations`.